A freelance developer, Ibrahim, has a morning job that must install packages and also call his client's staging server. The calls to staging fail with a `403`.

His Claude Code cloud scheduled task (research preview) inherits the network policy of its cloud environment, so he adds the domain to that environment, which is his own. From the **Edit scheduled task** dialog, he opens the environment's settings to reach **Edit cloud environment**. Under **Network access** he selects **Limited** and enters the staging domain in **Allowed domains**. He checks **Allow package managers**, which allows the default allowlist alongside his own domains. Selecting **Full** instead would give unrestricted access.

Ibrahim clicks **Save changes** and closes the **Edit scheduled task** dialog behind it. The new policy applies from the next run. These steps don't apply to an organization with the unified HIPAA configuration applied.